**How to Schedule a Meeting for a Specific Zoom User**

Step 3 of the "User and Meeting Creation Chain" use case in the Zoom plugin (part of Anthropic's knowledge-work-plugins repository) wraps meeting creation in a function named `createMeetingForUser(userId, meetingInfo, accessToken)`. To follow its pattern:

1. Address the request to `POST https://api.zoom.us/v2/users/{userId}/meetings`. Either the user's ID or the user's email can fill the `userId` slot.
2. Send an OAuth access token as a Bearer token in the `Authorization` header.
3. Build the JSON body from `topic`, `type`, `start_time`, `duration`, `timezone`, `agenda` and `settings`:

```javascript
{
  topic: meetingInfo.topic,
  type: meetingInfo.type || 2,  // 2 = Scheduled
  start_time: meetingInfo.startTime,
  duration: meetingInfo.duration || 60,
  timezone: meetingInfo.timezone || 'UTC',
  agenda: meetingInfo.agenda,
  settings: {
    host_video: true,
    participant_video: true,
    join_before_host: false,
    mute_upon_entry: true,
    waiting_room: true,
    ...meetingInfo.settings
  }
}
```

4. Override only what needs to change. A caller who omits them gets type 2 (Scheduled), duration 60 and the timezone 'UTC'. The default settings turn on host video, participant video, muting on entry and the waiting room, and turn off joining before the host. Because `meetingInfo.settings` is spread last, any value passed there replaces the default.
5. Collect the result. The function copies eight fields from Zoom's response: `id`, `topic`, `start_time`, `join_url`, `start_url`, `password`, `host_id` and `host_email`.
6. Handle the two status codes that the function translates. An HTTP 404 becomes an error saying the user was not found or is not active. An HTTP 429 becomes "Rate limit exceeded. Try again later." Every other error is rethrown to the caller unchanged.